A QA tester named Oskar needs to prove that the claude-quickstarts Vercel self-hosted sandbox demo works end to end, and to see why if it doesn't. From the demo's `vercel/` directory he creates a session and reads the function's log:

```sh
lock=../webhook-demo/claude-lock.json
agent=$(jq -r '.resources["./agents/webhook-demo.md"].id' "$lock")
environment=$(jq -r '.resources["./environments/webhook-demo.yaml"].id' "$lock")
ant beta:sessions create --agent "$agent" --environment-id "$environment" \
  --initial-event '{type: user.message, content: [{type: text, text: "Which tools do you have? Try each one."}]}'
vercel logs <project>.vercel.app
```

A working run logs `[webhook] event=session.status_run_started session_id=...` and then an `acked` line naming the new sandbox. The Sandbox's own output, the `[runner]` lines, appears in the Vercel project's Observability -> Sandboxes tab. The function also copies the runner's first 30 seconds of output into its own log, so a crash on start is visible from `vercel logs` alone.